A hiking-trail guide was assembled from three acquired apps, so its code calls Claude from many languages. The lead wants search terms that find every old client, paired with what to type instead.

For a move from Claude Models on Google Cloud (Google managed) to Claude Models on Google Cloud (Anthropic managed), where Anthropic runs the Claude API behind a Google Cloud project, each SDK has its own pair:

- Go: search for `vertex.WithGoogleAuth()` and use `googlecloud.NewClient()`.
- Rust: search for `vertex::ClientBuilder` and use `google_cloud::Client`.
- Ruby: search for `Anthropic::VertexClient` and use `Anthropic::GoogleCloudClient`.
- PHP: search for `Anthropic\Vertex\Client` and use `Anthropic\GoogleCloud\Client`.
- Java: search for `VertexBackend` and use `GoogleCloudBackend`.
- C#: search for `AnthropicVertexClient` and use `AnthropicGoogleCloudClient`.

Both the import and the code that creates the client change in every service, after the SDK package providing the new client is installed.